Claude Fable 5 improves on Claude Opus 4.8 in delegation and collaboration. It is significantly more dependable at dispatching parallel subagents, the agents to which it hands off work, and at sustaining them. Claude Fable 5 also reliably manages ongoing communication, both with long-running subagents and with peer agents.